**PM review flagged my success toast for Linked billing: "All set, your Claude account will now be charged." What's wrong with it?**

It claims more than you know at that point. Finishing the code exchange (trading the authorization code for a connection ID and OAuth tokens at `auth.claude.com`) establishes that the customer's Claude organization is linked to your app. Whether Anthropic can bill that organization is a separate question: a customer can link before it has billing set up, for example. Requests billed to such a customer can then be refused with `user_profile_not_billable`. Word the toast around the link, as in "Your Claude organization is now linked," and avoid saying that billing is active. Linked billing belongs to Claude Platform OAuth, which is in beta.